**Save changes** is needed for only some Inference hooks settings in Claude Enterprise. Click it to store a new **Prompt verdict timeout (ms)**. For the beta file check values, **File verdict timeout (ms)** and **Largest file size (MB)**, either click it or press Enter, and use **Discard** to drop the edit. Other controls save without it: each check switch, such as **Check files**, asks you to confirm and then saves on its own, and **Mode** and **Files over the limit** save as soon as you pick an option.